Saving a copy of a Claude Team plan invoice ends with the "Download invoice" option, which sits in a Stripe tab. An organization owner reaches that tab by clicking the "View" button beside the invoice they want, and Stripe then opens in a new tab. The invoices and their "View" buttons are found in the Invoices section.